**Can I leave a few old Claude Code runners up while migrating the rest to the Agent Proxy egress rule?**

No. Any runner in a self-hosted environment can take a session, so every runner and orchestrator in that environment that lacks the address of the self-hosted Agent Proxy (public beta) has to be stopped. Do this after any test runner passes its check.

Order matters. Stop the orchestrator first so that it starts no more runners, and then stop the existing runners. Stopping them interrupts their sessions. Start the replacements only under the egress rule, the network rule that limits what runners can reach.